Three sources can compete over a Claude Code subagent's effort level, and they rank in a fixed order. The `CLAUDE_CODE_EFFORT_LEVEL` environment variable wins over everything else here, and the `effort` field in the definition ranks last. Between them sits a value that Claude can supply for one invocation when asked for a particular level, which persists if the subagent is later resumed. That middle source is the per-invocation `effort` parameter, available for subagents other than forks from Claude Code v2.1.292 onward.